# Decision guide: how a federation issuer obtains signing keys

In the Anthropic Terraform provider (public beta), the `anthropic_federation_issuer` resource describes an external OIDC identity provider. Its optional `jwks` attribute decides how the issuer's signing keys are obtained. JWKS stands for JSON Web Key Set, and each key in it is a JWK.

**Is OIDC discovery enough?** Discovery is the default, so a new issuer can leave `jwks` out.

**Does the discovery URL differ from `issuer_url`?** Use the `discovery` option and set `jwks.discovery.discovery_base`.

**Should keys come from a named endpoint?** Use `explicit_url` and put the JWKS endpoint in its `url`.

**Should keys be written into the configuration?** Use `inline`, whose `keys` argument is a string holding inline JWK objects.

**Does TLS verification of the JWKS fetch need a custom certificate authority?** An optional `ca_cert_pem`, the custom CA in PEM format, is accepted under both `jwks.discovery` and `jwks.explicit_url`.

The choice affects the read-only `poll_status` attribute, which reports the live state of Anthropic's JWKS polling for the issuer. Inline-key issuers have no polling, so their `poll_status` is typically null. A null value is also typical when the status is temporarily unavailable or polling has not started yet. The attribute is populated on single-issuer retrieval and on list responses, archived issuers included.

One caution applies to later edits. Deleting `jwks` from the configuration keeps the issuer's current value, so an issuer set to `inline` does not go back to discovery that way. The arguments `check_jti` and `max_jwt_lifetime_seconds` also keep their current values when removed.